Claude Platform on AWS lists "All models" for Enterprise Frontier Safeguards (EFS) for customer traffic, which is in beta on the Messages API. The feature lets a company that serves Claude to its own customers offer them EFS, with safety data in a bucket the company or customer holds. Amazon Bedrock (bedrock-runtime) differs: its list is limited to Claude Fable 5.2, Claude Fable 5.1 and Claude Fable 5.